**Q: I'm choosing a Claude model for a debugging assistant. Do I need one of the big models to get the "reason before answering" behavior?**

No. That behavior is called thinking, and every Claude model has it. Thinking lets Claude work through a problem before it answers, much as a person uses scratch paper, and it keeps that work apart from the answer. The supported list runs from Claude Haiku 5.5 (`claude-haiku-5-5`) and Claude Haiku 4.5 (`claude-haiku-4-5-20251001`) to Claude Sonnet 5.6 (`claude-sonnet-5-6`), Claude Opus 5.6 (`claude-opus-5-6`) and Claude Fable 5.2 (`claude-fable-5-2`).

Availability therefore doesn't narrow your model choice. What does differ between models is the default setting and which values the Messages API's `thinking` field accepts. Multi-step work such as debugging, analysis and agent tasks gains the most from thinking.